**Strict sandbox mode** is an option on the **Overrides** tab of Claude Code's `/sandbox` command. It keeps command retries inside the Bash sandbox. Without it, Claude can by default ask to rerun a command outside the sandbox, for example after a failure. Two kinds of commands can still run outside the sandbox with strict mode on: those you exclude through `sandbox.excludedCommands`, and those you type after `!`.